**The pitch went well, so what next?**

Lukas, a developer at a small tooling company, described a gap in Model Context Protocol (MCP) authorization on a community call. Participants agreed that it was worth solving and that it belonged in MCP. He now wonders whether the idea counts as adopted.

It does not yet. With both standing questions of the MCP Authorization Interest Group answered yes, the work moves to him as proposer. Lukas drafts a SEP or a pull request to ext-auth, the repository for authorization extensions, through the normal SEP process. He gets sponsorship in the way the SEP guidelines describe. As the draft matures, he comes back to the Auth IG Call to present progress and demos. The group offers feedback and signals support, while acceptance stays with Maintainers and Core Maintainers.